A fresh CI container checks out the repository, starts a cloud review, and dies at once with `Error: Workspace not trusted`. No one is there to answer a prompt.

The DevOps engineer behind it needs the `--trust-workspace` flag of `claude ultrareview`, the Claude Code subcommand for the research-preview ultrareview. Available in v2.1.309 or later, the flag trusts the current folder for that run only, without asking, so a script or CI job can review a checkout that hasn't been trusted. It takes no value, so a PR number or base branch goes in front of it:

```bash
claude ultrareview 1234 --trust-workspace
```

She should trust a folder only if she trusts its code, because git and Claude Code can then run programs named in its git configuration and project settings.